# Timeline: a non-host participant records a Zoom meeting locally

This sequence follows the Windows Meeting SDK local recording example in the Zoom plugin for Claude (repository `anthropics/knowledge-work-plugins`), for an app that is in the meeting without being host. According to the plugin's guide, such a participant has to request recording permission.

**In the meeting.** `onInMeeting` initializes recording. As part of that, a `MeetingRecordingCtrlEventListener` is built with a lambda that calls `attemptToStartRecording()` once privilege is granted, and it is registered through `g_recordController->SetEvent(g_recordListener)`, whose `SDKError` is tested against `SDKERR_SUCCESS`.

**Role check.** The app looks up its own user record:

```cpp
IUserInfo* myInfo = g_participantsController->GetMySelfUser();
if (myInfo && myInfo->IsHost()) {
    attemptToStartRecording();
} else {
    if (!canStartRecording()) {
        // Wait for onRecordPrivilegeChanged callback
    }
}
```

**Permission missing.** Inside `canStartRecording()`, the call `CanStartRecording(false, 0)` returns `SDKERR_NO_PERMISSION`. The code sends `RequestLocalRecordingPrivilege()` to the host and returns false. A `SDKERR_SUCCESS` result would have meant that recording could begin, and any other error would only have been logged.

**Privilege granted.** The listener's `onRecordPrivilegeChanged` callback receives `bCanRec` as true and invokes the lambda.

**Recording begins.** `attemptToStartRecording()` runs the permission check again. When it passes, the function starts the recording, and the call fills in the start time:

```cpp
time_t startTime;
SDKError err = g_recordController->StartRecording(startTime);
```

**After the stop.** Once the app calls `StopRecording()`, Zoom converts the recording to MP4 with a process named `zTscoder.exe`. The app can watch that process to learn when the recording is ready.